**I'm new to Fireflies and keep seeing the name "Fred" on the Claude connector page. Who or what is it, and do I need to set anything up?**

Fred is the Fireflies AI assistant, and it comes with the Fireflies connector for Claude. For bigger jobs, Claude can hand Fred a question or a task, and Fred does the work itself. Two conditions apply. First, you have to keep the Fred permissions checked when you connect Fireflies to Claude, because using Fred requires them. Second, Fred sessions can use your AI credits, so work that Claude passes to Fred may draw on that balance.